**My skill runs a background loop in Claude Code and shouldn't pause to ask me questions. Can I block a tool just for this skill?**

Use `disallowed-tools` in the `SKILL.md` frontmatter. Claude Code denies calls to the listed tools while the skill is active. The value can be a space- or comma-separated string, or a YAML list.

```yaml
---
name: background-loop
disallowed-tools: AskUserQuestion
---
```

Scope matters here. Unless the skill sets `context: fork` (which runs it in a forked subagent), the restriction covers calls Claude makes after you or Claude invoke the skill, and it lasts for the rest of that turn. One exception is shared with deny rules: the field can't block the `EndConversation` tool while any other tool remains.